**Disconnecting a device's Claude Code from Claude for Government**

Taking a device out of the Claude for Government configuration for Claude Code (early access) happens in two steps, in a set order. Users sign out first, and the managed settings that point Claude Code at the agency's gateway are removed second. Those managed settings are the administrator-placed keys such as `forceLoginMethod` and `forceLoginGatewayUrl`. For the sign-out step, each user of the device opens a terminal and runs this command:

```bash
claude auth logout
```